**Q: Every few days I add another regex because Claude Sonnet 5.5 explains its steps before the JSON I asked for in the prompt. Is there an end to this?**

Yes, if structured outputs are available to you. With that feature the response text is JSON matching your schema, so there is nothing to extract and the regexes can go.

What you're seeing is typical of JSON requested in a prompt. On tasks that take a few steps of reasoning, Claude Sonnet 5.5 often works the problem out in the response text and puts the JSON at the end. That JSON usually holds the right answer, but a parser expecting the whole response to be JSON fails. Keep the prompt-based approach only as a fallback for cases where structured outputs can't be used.